Teable is a plugin in the Claude marketplace, made by Teable, for working with Teable projects from Claude. With it, a user can browse tables and fields, and can query, create, update and delete records. The plugin also runs SQL, limited to read-only queries, and reaches the rest of the Teable API. For app development, it supports building Teable apps locally with `teable`, Teable's command-line interface (CLI).